# Starting from the Feed or from the Bundle: A Comparison

Code that checks the Access Transparency transparency log (beta) can meet a leaf in two ways. It can rebuild the leaf from an event on `GET /v1/compliance/activities`, or it can read the stored bytes from an entry bundle at `GET /v1/compliance/transparency_log/tile/entries/{index}`. Each leaf begins with a byte naming its version, and the two approaches treat that byte differently.

| | Rebuilding from the Activity Feed | Reading an entry bundle |
| --- | --- | --- |
| Input | The event as served | Raw leaf entries |
| Version visible? | No, and the proof endpoints do not report it either | Yes, in the entry's first byte |
| Version duty | Try each eligible version | Reject an unknown version byte |

**From the feed.** The missing version is not an obstacle. Look at which optional fields the event has as strings, and rebuild an entry under every version that includes all of them, skipping the rest. With no optional field, that means `0x01` and `0x02`, whose entries share their JSON but differ in the first byte and the hash. With a string `user_profile_id`, it means `0x02` only. One rebuilt leaf hash matching the event's inclusion proof is enough.

**From the bundle.** This is the only place where a leaf's version can be seen, and reading entries brings two rejection rules. Refuse an entry whose version byte your code does not recognize, and refuse a leaf whose `type` is neither `anthropic_access` nor `cmek_preserve`. New fields, new event types, and rule changes all ship under a new version byte, so an unfamiliar byte can signal rules that your code does not implement.